# How to Connect Google Calendar to Claude and Ask a First Question

Setup for Claude's Google Calendar connector happens once, from your connector settings. Afterward Claude can use it in any conversation where you turn it on.

## Connect

1. Open the Connectors directory at claude.ai/customize/connectors. (On Team and Enterprise plans, an Owner or Primary Owner must have enabled Google Calendar for the organization first.)
2. Select **Google Calendar** to open its page.
3. Select **Connect**, **Connect to Claude**, or **Add**. Use whichever label the page shows.
4. Sign in to your Google account and grant the requested permissions.
5. Back in Claude, check claude.ai/customize/connectors/yours. Google Calendar should be listed with no **Connect** button.

## Turn it on in a conversation

Select **+** at the lower left of the message box. Look under **Connectors** or **Plugins** for **Google Calendar**, and turn it on.

## Ask

Begin with a question about your schedule:

- What meetings do I have tomorrow?
- Do I have any conflicts next week?
- Who's attending the budget review meeting?

Requests for changes work the same way, for example: "Add a 30-minute budget review to my calendar on Friday at 2 PM." In some settings, such as the **Auto** permission mode, Claude can make that change without asking first. Stay in the same conversation to follow up on attendees, event timing and duration, or related meetings and patterns.

## Watch for guest emails

Adding, changing, or deleting an event through Claude can cause Google Calendar to email the event's guests. If you don't want those emails sent, tell Claude not to notify them.